# Worked Example: One File Through the Memory Tool Commands

In the Claude Platform's beta Messages API, `BetaMemoryTool20250818Command` is a union of six command objects. The `command` field tells them apart and holds one of `"view"`, `"create"`, `"str_replace"`, `"insert"`, `"delete"` or `"rename"`. This example follows a single notes file through five of them. The paths and text are illustrative.

The file begins with `BetaMemoryTool20250818CreateCommand`. Its `path` says where the file should be created, and `file_text` is the content written to it.

```json
{"command": "create", "path": "notes/trip.txt", "file_text": "Depart Monday\nBring maps\nCall hotel\n"}
```

To read it, `BetaMemoryTool20250818ViewCommand` takes a `path`, which may point to a file or a directory. The optional `view_range` selects specific lines and must be an array of exactly two numbers.

```json
{"command": "view", "path": "notes/trip.txt", "view_range": [1, 2]}
```

A change of plan calls for `BetaMemoryTool20250818StrReplaceCommand`. Here `old_str` is the text to search for and replace, `new_str` is the replacement, and `path` names the file being edited.

```json
{"command": "str_replace", "path": "notes/trip.txt", "old_str": "Depart Monday", "new_str": "Depart Tuesday"}
```

Next the file gets a new name. `BetaMemoryTool20250818RenameCommand` uses two fields: `old_path` for the current path and `new_path` for the new one. It applies to files and directories alike.

```json
{"command": "rename", "old_path": "notes/trip.txt", "new_path": "notes/trip-final.txt"}
```

Once the notes are no longer needed, `BetaMemoryTool20250818DeleteCommand` removes them. Its `path` can name a file or a directory.

```json
{"command": "delete", "path": "notes/trip-final.txt"}
```

The remaining command, `"insert"`, is the sixth member of the union and adds text at a given line of a file.